A bookkeeper helping a small café owner with his personal crypto records notices that dozens of transactions need the same correction. Fixing them one at a time is slow, but changing them all at once makes her nervous: what if the result comes out differently from what she intended?

If the records are in Summ, the crypto tax reporting service, its connector on the Claude marketplace addresses both concerns. The connector lets an AI assistant work directly in a Summ account, and the listing says a user can ask it to bulk edit transactions, "with an undo path if a change doesn't land the way you expected." The tool list includes `bulk_edit_transactions`. The bookkeeper can request the batch change in plain language, look at the outcome, and use the undo path if it is not what she expected.